Running a renewal job every Sunday sounds simple, but the developer of a beekeeping-supplies shop doesn't want a new certificate cut each week for the link between Claude and her stock server. She asks whether the job can skip itself when there is plenty of time left.

It can, for an MCP tunnel (research preview on Claude Platform) deployed with Docker Compose and programmatic access. The setup component's `renew-cert` command accepts `--renew-before=720h`, which turns the run into a no-op whenever more than 30 days of validity remain on the server certificate. That makes it safe on a fixed schedule. The job should run from inside `mcp-tunnel/`:

```bash
docker compose run --rm setup renew-cert --output=dir:/data --renew-before=720h
```

No restart step has to follow, because the proxy polls `tls.cert_file` and reloads it. Manually provisioned tunnels have no `setup` service and renew with `openssl` instead.